`web_fetch` and `web_search` count as two distinct tools in the agent toolset of Claude Managed Agents (beta header `managed-agents-2026-04-01`). Each has its own entry in `configs`, the per-tool array of the `agent_toolset_20260401` toolset, so turning both off requires two objects:

```json
"configs": [
  { "name": "web_fetch", "enabled": false },
  { "name": "web_search", "enabled": false }
]
```

Either entry should change to `"enabled": true` only when the agent's job, as described, needs the web. A general-purpose or open-ended job keeps both off.